**Create Action URL: what goes in the path?**

Terse question. Claude API, `action_urls` route. Which ID do I substitute into the path, the workspace or the profile?

**Answer:** The profile. The Claude API's Create Action URL endpoint, which makes a link that sends a profile's end customer to the Verification Portal, has exactly one path parameter: `user_profile_id`. It is a string, and it holds the ID of the user profile that the action is for. These IDs have the form `uprof_...`.

```
POST /v1/user_profiles/{user_profile_id}/action_urls
```

A workspace ID does not belong in the path. The endpoint accepts an optional `anthropic-workspace-id` header, which is separate from the `user_profile_id` path parameter.